**One value, two causes, in OpenAI SDK compatibility**

Hitting the token limit and failing to match a structured outputs schema look alike to code that reaches Claude through OpenAI SDK compatibility: either way, `finish_reason` is `length`. Code that treats `length` as proof of running out of tokens can misread the second case, which on models later than Claude 5.5 is the Claude stop reason `schema_enforcement_failed`.